**Pointing an agent at an MCP server by URL (TypeScript Agent SDK)**

For an MCP server reached at a URL, the TypeScript Agent SDK needs two values: the `url` and a `type` of `"http"` or `"sse"`. Unlike a stdio config, where `type` may be omitted, here it is mandatory. A `headers` map of strings, a numeric `timeout` and a boolean `alwaysLoad` can be supplied in either case. The `"http"` shape is called `McpHttpServerConfig`, and the `"sse"` shape is `McpSSEServerConfig`.

```typescript
mcpServers: {
  remote: {
    type: "http",
    url: "https://example.com/mcp",
    headers: { Authorization: "Bearer TOKEN" }
  }
}
```